**Is a lockfile required for a server's own command?**

For the `command` of an MCP or LSP server, a lockfile is a recommendation, provided the plugin comes from an organization with Verified status in the Claude plugin directory. The recommended file sits in the root of the plugin folder and pins every package. Omitting it doesn't stop submission, although hooks, skills, and scripts do need one. Validation may show a warning titled **Installs code in a way the directory can’t check**.